**Beyond the OAuth starters, what else does Zoom have in its REST API samples? I'm curious about WebSockets and webinar sign-ups in particular.**

Both topics are covered in the REST API group of the official Zoom sample list, part of the Zoom plugin in Anthropic's `knowledge-work-plugins` repository. For WebSockets, `websocket-js-sample` is a connection demo and `websocket-redis-example` pairs WebSocket with Redis. For webinar sign-ups, `sample-registration-app` shows webinar registration with rate limits. The group also contains `task-manager-sample`, described as a "Unified build flow showcase". All four are Zoom's own repositories under `github.com/zoom`.